**We're sending Claude's summaries of a whole set of leases to tenants who aren't lawyers. What should I watch for?**

Two success criteria for legal summarization apply directly to that situation. The first is readability: the text should be clear and easy to understand, and when the audience isn't made up of legal experts, it should contain no legal jargon that could confuse them. Your tenants are that kind of audience. The second is consistency, which matters whenever several documents are summarized. Claude should keep the same structure and the same approach in each summary, so check the set as a whole as well as each lease summary on its own.